**Q: If we move from a `managed-settings.json` file to server-managed settings, do the key names change? And where does the policy actually live?**

The keys stay the same. Claude Code's managed policy keys are identical across delivery mechanisms, and what differs is the place and shape in which each mechanism stores them. A macOS configuration profile uses a managed preferences domain, for instance, while the Windows registry holds the JSON in a value named `Settings`. A few keys are tied to particular sources, so check those before moving.

With server-managed settings, the policy is held on Anthropic's servers, or on your organization's gateway if you run one. Claude Code also keeps a local cache of it, which it can apply at startup.